**My delete call on a Claude Managed Agents memory came back 409 with `memory_precondition_failed_error`. I thought preconditions were only for updates?**

They apply to deletes too. In the beta Memories API, `"memory_precondition_failed_error"` is the `type` of `BetaManagedAgentsMemoryPreconditionFailedErrorObject`. It comes back with HTTP status 409 when a request's precondition doesn't hold for the memory's current state.

Two examples of such a precondition are `precondition` on an update and `expected_content_sha256` on a delete. So a delete that sends `expected_content_sha256` can get this error when that check fails against the memory as it is now. Besides `type`, the error object has an optional `message` string.